**Q: My harness and the server disagree about conversation history after Claude's server-side compaction. How do I sync them?**

Mirror the truncation on the client. Anthropic's May 13, 2026 computer and browser use article recommends that when a response reports that compaction (the beta server-side summarization) occurred, you drop everything before the compaction marker from your local messages array before the next turn. Its example finds the applied edit whose type is `compact` and slices from that entry's `message_index_after_compaction`:

```python
def truncate_to_last_compaction(messages, response):
    context_mgmt = getattr(response, "context_management", None)
    if not context_mgmt or not context_mgmt.get("applied_edits"):
        return messages

    compaction = next(
        (e for e in context_mgmt["applied_edits"] if e["type"] == "compact"),
        None,
    )
    if compaction is None:
        return messages

    keep_from = compaction["message_index_after_compaction"]
    return messages[keep_from:]
```

If no compaction happened, the messages come back unchanged.